**Q: I corrected my OAuth settings, but the MCP Inspector keeps failing. Each `npx` run starts clean, doesn't it?**

It doesn't. The MCP Inspector keeps tokens and client details between runs, so it can go on failing against your Model Context Protocol (MCP) server after the authorization configuration is fixed. Add `--relogin` to discard what it stored:

```bash
npx @modelcontextprotocol/inspector --cli http://localhost:3000/mcp --transport http \
  --protocol-era modern \
  --client-metadata-url https://app.example.com/oauth/client-metadata.json \
  --method tools/call --tool-name add --tool-arg a=2 b=3 \
  --relogin
```

The flag removes both kinds of stored data, the tokens and the client details. Try it before you conclude that the configuration fix was wrong.